Generic keyword searches in Notion keep giving an agency account manager pages that have nothing to do with her client's own rules for writing. The Notion tips in the discover-brand skill of Tribe AI's Brand Voice plugin for Claude Cowork offer three ways to narrow the hunt. First, search the company name together with the word "brand", which is meant to find company-specific guidelines. Second, check for databases titled "Brand Assets", "Marketing Resources" or "Content Library". Third, look for pages tagged "brand", "marketing" or "style". Each tip uses a different handle: the first relies on the query text, the second on database titles and the third on page tags. The tips appear in the skill's `search-strategies.md` reference file.